**Stopping every generated site from looking alike**

If several interfaces built with Claude Opus 4.5 or Claude Opus 4.6 share the same layout, components and mood, the system prompt can ask for variety directly. Anthropic's wording is:

```text
Interpret creatively and make unexpected choices that feel genuinely designed for the
context. Vary between light and dark themes, different fonts, different aesthetics.
```

Alongside this, Claude is told to steer clear of layouts and component patterns that are predictable, and of cookie-cutter design with no character specific to its setting. All of it comes from the sample system prompt tagged `<frontend_aesthetics>`.